Claude Fable 5.2 can be barred from calling tools on a turn, but it cannot be compelled to call one through a request setting. Prohibiting calls works with `{"type": "none"}`. Compelling them, whether for any tool (`any`) or a named one (`tool`), returns a 400 `invalid_request_error`, even when the request only counts tokens at the token counting endpoint. Code from Claude Fable 5, which accepts all four values (`auto`, `none`, `any`, `tool`), should be searched for forced uses of `tool_choice`.